`hipaa-default`, Claude Code's mod for organizations under HIPAA, has stated limits when it checks a mod's file and process calls, such as `$.fs.read` or `$.process.run`. A content rule, like `Bash(rm *)`, holds a command's plain form only. Neither a content rule nor a file rule holds what a program does once it runs. A `PowerShell` rule is not matched at all: it makes a process unreadable where the program is PowerShell or where there is no Bash.